**Knowing what time a Claude Code mod sees during a test**

Omar's Claude Code mod, plugin code whose hooks handle events, stamps each saved note with the result of `$.clock.now()`. He wants a TypeScript test that compares the stamp with an exact number and does not know what time the mod will read.

The mock clock from `claude-code/testing` settles it. This clock moves only when the test moves it, and its `clock.now()` method returns the mock time, the same value that the mod's `$.clock.now()` resolves to:

```typescript
const clock = mock.clock(on, { now: 5000 })
await clock.advance(1000)
expect(clock.now()).toBe(6000)
```

A note saved at this point carries `6000`, so Omar can compare the stamp with `clock.now()`. The mock clock is required for such a mod. Without it, `$.clock.now()` fails with `no implementation for clock.now`.